"Your own CA" is the second certificate option for a Claude Enterprise MCP tunnel, considered after "Your own server certificate." It fits a deployment that can't have a setup token or can't have access to `api.anthropic.com`. You create the certificate authority (CA), and its key is in the deployment. A setup token is the Owner-issued credential for adding or revoking a CA on the tunnel, and the Owner skips creating one under this option.